**Seeing Claude's Word edits as deletions and insertions**

After a request like "Rewrite section 4.2 to cap damages at 12 months of fees, and make it mutual," a reviewer may want old and new wording both on view. Old text marked as a deletion and new text marked as an insertion, each accepted or rejected in Word's own review pane, is what tracked changes mode provides in the Claude for Word add-in (Pro, Max, Team, and Enterprise plans). Each revision should be read before it is accepted.